The Zoom MCP server bundled with the partner-built Zoom plugin for Claude may fail to appear in the client. The plugin's troubleshooting guide treats this as a connection issue and gives three steps: confirm that the plugin is enabled, confirm that the environment variable `ZOOM_MCP_ACCESS_TOKEN` is set, and restart Claude Code so that the bundled MCP server restarts.